Avoiding junk reports in TRES Finance starts with checking a GraphQL query for argument, type and selection mistakes before it runs. Finding out which extra filter a generator needs starts with a minimal trigger that carries just the export parameters, after which the error messages point to what is missing. Both practices come from the tres-report-create skill of the TRES Finance plugin for Claude Code, and the pre-execution check uses the tres-mcp tool `validate_query`.